**You just subscribed to new event types; now what?**

Adding event types to an organization webhook endpoint (Claude API, beta) for the first time is one of three moments that call for a manual check. The other two are the end of an endpoint outage and the re-enabling of an endpoint. Beyond those, schedule the check regularly, for example daily. Each run verifies that `state` reads `enabled`, then inspects the user profiles, encryption keys, or customer-owned storage buckets that your subscribed events concern. This routine is called catching up on missed events.